**Do I put the project number in the Google Cloud secret store settings?**

*I'm pointing our self-hosted Claude Managed Agents server at Google Cloud Secret Manager for vault credentials. I was going to paste the numeric project number into the config.*

Use the project ID. The `project` field of the `secret_store` section expects the ID and not the number. A complete block for the server's settings file looks like this:

```yaml
secret_store:
  type: gcp_secret_manager
  project: my-project        # the project ID, not its number
  prefix: cma-server-prod--
```

Setting `type` to `gcp_secret_manager` selects Google Cloud Secret Manager. The `prefix`, such as `cma-server-prod--`, is the name prefix you set aside for the server. Once the section is in place, each new vault credential's secret goes to Secret Manager under that prefix, and the server's database keeps a reference only.